**Two Claude Code sessions answer to the same name**

If you tell Claude to message a session by name and several live sessions respond to that name, the message does not go out right away. Claude first asks you to say which session you intend. The name can be written by hand, for example `@api-worker`, since choosing from the typeahead is not required. This handling of ambiguous names is part of `@` session mentions in Claude Code cross-session messaging, supported from v2.1.232.